**Q: Once my request reaches Anthropic, what does Claude do with it before any text comes back? A high-level outline is enough.**

Claude processes a request to the Anthropic API in four main stages, in this order:

1. **Tokenization** breaks the input text into smaller chunks called tokens.
2. **Embedding** converts each token into a long list of numbers that represents its possible meanings.
3. **Contextualization** refines those numbers according to the surrounding words, to find the most likely meaning.
4. **Generation** calculates probabilities for each possible next word, selects one, and repeats.

Together these stages make up the model processing phase, which begins after your server's request arrives at Anthropic and ends before the response returns to your server.